**Computing an image's cost from its width and height**

A 1075x1520 scan spans 39 steps of 28 pixels across and 55 down, once partial steps are rounded up. Multiplying gives 2145, the image's size in visual tokens, which is how the Claude API counts image cost. The general formula is `ceil(width / 28) * ceil(height / 28)`, and in Python it reads:

```python
import math

width, height = 1075, 1520
tokens = math.ceil(width / 28) * math.ceil(height / 28)  # 2145
```

That total is under the 4784 cap of Claude 4.7 and later models and over the 1568 cap of other models.